**Quickest way to make a Terraform-managed Claude Tag channel drop all its overrides and inherit instead?**

Apply an empty settings object:

```hcl
settings = {}
```

On `anthropic_beta_claude_tag_slack_channel`, and equally on `anthropic_beta_claude_tag_slack_workspace`, this clears five settings in one apply: `enabled`, `instructions`, `model`, `environment_id` and `guest_policy`. Each one is then inherited.

Copy out anything you might want later, since the stored values are unrecoverable. Check the side effects too: clearing `enabled` can switch Claude on or off, and clearing a `guest_policy` of `restrict` can let Claude answer with a Slack guest present. If the channel or workspace stores a restricted runner pool in `environment_id`, the apply fails with `runner_pool_restricted` and stores none of that resource's changes. The Claude Tag API is a beta for Claude Enterprise organizations.